**Command (Claude Code)**

A command is a reusable instruction that you invoke by typing `/name` in the Claude Code prompt. Built-in commands control the session, and `/clear`, `/model`, and `/compact` are examples. You can add your own by defining them as files in `.claude/commands/` or by installing them from a plugin. For packaging multi-step commands, skills are the recommended approach.